**Keeping orchestrator and worker prompts consistent**

When you rewrite a worker's system prompt in a Claude Managed Agents (beta) team, check the orchestrator's system prompt too. No server-side check catches a mismatch between what the orchestrator is told about its workers and what those workers are instructed to do. A team with more than one kind of worker should have each kind named in the orchestrator's prompt. This upkeep falls to the developer because worker prompts are invisible to the orchestrator, whose `create_agent` tool accepts an agent name and a task string.